**Our replies are only a few paragraphs, so I sized `max_tokens` to the visible answer. What number is sensible for Claude Opus 5.6?**

Sizing to the visible answer leaves out thinking. On Claude Opus 5.6, thinking counts toward `max_tokens`, which means a low limit can cut off a long turn. The recommended starting points are 128,000 for agentic coding, or 64,000 for other work at `xhigh` or `max` effort. With limits that large, stream the response. The parameter name varies by SDK language: it is `maxTokens` in Java and PHP, and `MaxTokens` in C# and Go.